`archived_at` and `created_at` are read-only String timestamps on each item of the Anthropic Terraform provider's `anthropic_beta_memory_stores` data source. `archived_at` gives the time the memory store was archived, in RFC 3339 format, or `null` if it hasn't been archived. `created_at` gives the time the store was created, also in RFC 3339.

```hcl
data "anthropic_beta_memory_stores" "all" {
  include_archived = true
}

output "archived_times" {
  value = data.anthropic_beta_memory_stores.all.items[*].archived_at
}
```